**Subagent reports (Claude Managed Agents multiagent sessions, beta)**

A subagent's report is the only part of a delegated piece of work that comes back to the coordinator, the agent that handed the work out. Each piece runs in its own thread (an isolated event stream) that begins with a fresh context window, and the threads run in parallel in one container. Because the pages, files and intermediate steps stay in those threads, the coordinator's context stays small.